Quick Probes is a list of three tests in the Meeting SDK Android runbook of the Zoom plugin for Claude. The first is that init and auth succeed before any join or start attempt. The second is that the join/start flow completes once on the target platform without stale state. The third is that the core media controls, audio, video and share, respond to expected events.